Back from leave, a project coordinator faces hundreds of unread messages in his Google inbox. He has been guessing at keywords in the search bar and opening threads one by one to work out what changed.

Claude's Gmail connector lets him ask in ordinary language instead. With Gmail connected and turned on in the conversation, he can make requests like these:

- "What did Sarah say about the project deadline?"
- "Find emails about the Q4 budget review"
- "Summarize my conversation with the sales team last week"
- "Draft an email to the sales team about next week's review"

The first answer need not be the last. In the same conversation he can follow up to ask for more detail, have Claude find related threads, or get a summary of a longer exchange.